A real estate CRM built in PHP has Claude extract landlord profiles, each listing the properties that person owns. The developer declared `public array $addresses;`, and nothing in the generated schema says what shape each entry should have.

PHP's `array` type doesn't name its element type, so the Anthropic PHP SDK needs a hint when it builds the JSON schema for Claude's structured outputs. Setting `itemClass` on the `#[Constrained]` attribute declares the array as a list of nested models:

```php
use Anthropic\Lib\Attributes\Constrained;
use Anthropic\Lib\Concerns\StructuredOutputModelTrait;
use Anthropic\Lib\Contracts\StructuredOutputModel;

class Address implements StructuredOutputModel { use StructuredOutputModelTrait; public string $street; }

class Landlord implements StructuredOutputModel
{
    use StructuredOutputModelTrait;

    #[Constrained(itemClass: Address::class, minItems: 1)]
    public array $addresses;
}
```

The SDK now adds an `items` schema describing `Address`, and `minItems: 1` requires at least one entry. The element class must itself be a `StructuredOutputModel`. Arrays of scalars such as `string[]` produce an unconstrained `{"type":"array"}`.